**Incremental sync keyed on `updated_at`: safe for `claude_duet` sessions?**

My job only downloads a transcript again when the session's timestamp advances.

**Answer:** It isn't safe for those. A Claude Duet session, which the Compliance API remote session endpoints return in beta to Claude Enterprise organizations, can gain messages while `updated_at` stays the same. A timestamp check would skip those new messages. Refetch Claude Duet transcripts periodically, whatever the timestamp says:

```bash
curl --fail-with-body -sS \
  "https://api.anthropic.com/v1/compliance/apps/sessions/remote/$SESSION_ID/messages" \
  -H "x-api-key: $ANTHROPIC_COMPLIANCE_ACCESS_KEY" \
  -H "anthropic-version: 2026-10-21"
```

Set `$SESSION_ID` to the session's ID, use a Compliance Access Key with the `read:compliance_user_data` scope, and keep paginating until `next_page` is `null`.